# Replacing the Claude Code sandbox proxy with your own

By default, Claude Code starts its own proxy for the HTTP traffic of sandboxed commands and its own proxy for their SOCKS traffic. Two settings under `sandbox.network` let you substitute a proxy that you operate.

`httpProxyPort` redirects HTTP traffic. Organizations use it when they want to inspect HTTPS traffic, enforce filtering rules of their own, or keep a log of requests. `socksProxyPort` redirects SOCKS traffic to your own SOCKS5 proxy. Each value is a number naming a local TCP port, and each key is unset by default.

```json
{
  "sandbox": {
    "network": {
      "httpProxyPort": 8080,
      "socksProxyPort": 8081
    }
  }
}
```

Responsibility for filtering moves with the traffic. Once requests go to your proxy, that proxy decides what passes, and Claude Code no longer applies its domain lists or its network prompts to them. An `allowedDomains` or `deniedDomains` list is therefore not enforced on traffic sent to your proxy.

Setting only `httpProxyPort` leaves sandboxed commands able to use the built-in proxy for SOCKS traffic. Add `socksProxyPort` when your proxy should carry SOCKS connections as well.

Two network layouts need extra handling. If the network requires a corporate proxy, configure your own proxy to forward to it. If the proxy runs on another machine, set the `HTTPS_PROXY` environment variable instead of `httpProxyPort`.

User settings (`~/.claude/settings.json`) or managed settings, which your organization deploys, are the reliable homes for these keys, since several sandbox restrictions make Claude Code ignore them in project and local settings. When `allowManagedDomainsOnly` is set, only managed settings can set them.